Before a board meeting, a strategy analyst at a grocery group is asked to name retailers that have actually put an AI model to work across their business. Anthropic's enterprise AI transformation guide for retail gives three real-world examples of Claude deployments, each from a different kind of company. Shopify is a global e-commerce platform that powers millions of merchants and uses Claude in its merchant assistant. L'Oréal is a global beauty company that uses Claude to let employees analyze business data. Lotte Homeshopping is a Korean home shopping operator that uses Claude for quality assurance and supplier support. The guide presents the three together to show retail and e-commerce organizations using Claude to transform operations across multiple functions simultaneously.